**How to audit an existing chat client before turning on Resumable Messages**

Suppose your application already streams replies from the Claude API and you want to enable Resumable Messages, the beta feature (header `resumption-2026-10-08`) that continues an unfinished turn with a resumption token. Work through these checks first.

1. **Update the parser.** The feature defines response fields, stop reasons and stream events of its own. Teach the display to skip a delta with `replayed: true` when that output is already on screen, while the block builder still consumes every delta.

2. **Make the token optional in your state.** Some responses stop and carry no token. For an unfinished turn with no usable token, you can retry an earlier resuming request while its token is valid, start again without the turn's blocks and clear its output, or send a `user` message after the complete blocks. A full context window calls for shortening the conversation and starting again.

3. **Find code that alters requests between calls.** Rules determine which fields may change on resumption. A disallowed difference returns a 400 error with `resumption_request_changed` in `error.details.error_code`, and even a change in key order can count as a difference.

4. **List the features you combine it with.** Tools, the SDK, message threads and the Message Batches API each have special rules under Resumable Messages. On a message thread with no token, send the full conversation in a new create request unless you are only adding a `user` message. Send the full conversation too if that request returns `thread_not_found`.

5. **Replace older recovery logic.** For a request that enables Resumable Messages, its fixes take the place of the steps that other features give for the same stop.